**Why does an MCP server declaration have no token? (Claude Managed Agents, Ruby)**

Look at an `mcp_servers` entry on a Managed Agents agent and you find no secret in it:

```ruby
mcp_servers: [
  {type: "url", name: "github", url: "https://api.githubcopilot.com/mcp/"}
]
```

That is by design in this beta API. Auth for an MCP server, whether a GitHub MCP credential or an OAuth token for Slack, is kept apart from the agent in a credential store called a vault. Each session names the vaults it should use. With the Ruby SDK, you add `vault_ids: [vault.id]` to the arguments of `client.beta.sessions.create`.